Stefan is building a chat viewer for a language school and planned to use one list of content kinds everywhere. He then finds two similarly named types and asks whether they hold the same things.

They do not. In the Claude API beta Messages reference, both are unions, meaning a value may be any one of several listed types, but the lists differ. `BetaContentBlock` includes `BetaTextBlock`, `BetaThinkingBlock` and `BetaRedactedThinkingBlock`, plus 15 more types, for 18 in all. `BetaContentBlockParam` includes `BetaTextBlockParam`, `BetaImageBlockParam` and `BetaRequestDocumentBlock`, plus 21 more, for 24 in all.

Even text has a distinct type in each union: `BetaTextBlock` in the first and `BetaTextBlockParam` in the second. Stefan keeps two separate lists in his code, and he makes sure neither stops at the first three types, since each union continues well beyond them.